Before adding a new tool, Mei, chief of staff at a twelve-person startup, wants to check whether it covers the questions her founders keep raising: what to build, whether the numbers are healthy, when to raise money, how to find buyers and whom to hire.

For SuperMe, a plugin in the Claude marketplace on claude.com, the listing answers under "What's included". It shows six skills, each described by the kind of question it is meant for:

- `ask-how-others-handle-this`, for what to do or how others handled something in business, work or career
- `choose-what-to-build`, for prioritizing features or a roadmap
- `evaluate-metrics`, for whether a number or test result is good or real
- `fundraise`, for whether, when or how to raise money
- `get-customers`, for getting customers, launching or growing
- `hire-someone`, for hiring

Mei can match each founder question to one of these names, then select "Add to Claude" on the SuperMe listing.